**Reminder text resent as user messages in Claude Code**

Part of the reminder and attachment text that Claude Code adds to a conversation travels as system messages. Should the API object to where one of them sits, Claude Code makes a single retry in which the same text goes out as ordinary user messages. Sibling placement errors such as `use the top-level 'system' parameter for the initial system prompt` set off this recovery. So does the wording that Claude Code began recognizing in v2.1.280: `role 'system' must precede an 'assistant' message or end the array`.